**Source statements in Claude tool results**

A source statement is text that application code adds to a tool result to say where third-party content came from. On the Claude API it belongs in the same result that passes the content on to Claude. A mail-reading tool, for instance, would say that the text is the body of an email from an outside sender. For applications with async tools, this lowers the risk from prompt injection, but it doesn't remove it or replace code checks on risky steps.